**Can I point a Claude Managed Agents session straight at `./data.csv` on my laptop? Go.**

A session's file resource refers to an uploaded file by ID, so upload the file first. Open it with the standard library, defer the close, and pass the open file to `client.Beta.Files.Upload` in the `File` field:

```go
csvFile, err := os.Open("data.csv")
if err != nil {
    panic(err)
}
defer csvFile.Close()

file, err := client.Beta.Files.Upload(ctx, anthropic.BetaFileUploadParams{
    File: csvFile,
})
if err != nil {
    panic(err)
}
fmt.Printf("File ID: %s\n", file.ID)
```

Hold on to `file.ID`. It becomes the `FileID` of the `anthropic.BetaManagedAgentsFileResourceParams` that mounts the file when you create the session with `client.Beta.Sessions.New`.